**Our analysts already use the `model-builder` Cowork plugin. I assume the Managed Agent version in anthropics/financial-services is a separate codebase that we'd have to keep in sync by hand?**

No, the two share the same source. The Model Builder managed-agent template and the `model-builder` Cowork plugin are one agent offered on two surfaces. The directory `managed-agent-cookbooks/model-builder` is the Managed Agent cookbook version, meant for creating the agent through `POST /v1/agents`. The repository's cookbook README describes each such directory as a deploy manifest that references the canonical system prompt and skills from the matching plugin, so there is one source of truth. Analysts install the plugin, while a platform team deploys the template.